A systems administrator at a furniture factory is tired of vague requests like "send us the production data," which always lead to another phone call. When the custom-connector skill in Anthropic's Claude for Manufacturing plugin lands on Tier 7 of its access ladder, the scheduled export contract, the deliverable is a specification that the customer's IT can implement without a follow-up call. It covers five things:

- Exact fields, with types and units
- File format, encoding and delimiter
- Naming convention and landing path in the M365 folder
- Cadence, and what time window each file covers
- What to do about late or corrected records

With those settled in writing, the administrator knows which fields to pull, how to write and name each file, where to put it, how often to run it, and how to handle a record that arrives late or changes.